Installing or updating Claude Code on a self-hosted runner's host with the native installer needs port 443 access to a download host, and sessions need that same host at runtime only if they install plugins from the official Anthropic marketplace. That host is `downloads.claude.ai`. The install counts and metadata that `/plugin` displays during a session come from elsewhere, namely `storage.googleapis.com`, also on port 443. Both apply to self-hosted environments, the Team and Enterprise public beta that runs cloud sessions on runners in your network.